Every quarter, Priya gets asked which of her two CRMs holds the Okafor family's records. She would like to answer once and be done.

In Anthropic's estate-and-tax-brief skill, part of Claude for Financial Advisors, Claude is told to offer a way to save that choice. The offer opens the reply that takes her answer, before Claude's first read of the system she named, even if she also gives a different name to search. She saves it herself by pasting this line, filled in, into **Settings → General → Instructions for Claude**:

"For the [household] household, treat [system] as the book of record for [data type]. Don't ask me to choose again for this household."

The skill states that Claude can't write those settings, so it must never offer to save the choice itself or say that it has.